Programmatic tool calling is one of four levers for a Claude API agent loop whose latency comes from the number of model calls it makes. The others are prefetching what the application already knows, returning more per call, and moving steps into code. Two of them carry a known risk: a prefetch can push back the first visible output, and returning bigger pages of results adds input tokens.